Analyzing how visitors behave on a website, and optimizing the experience they get there, can be done through an AI assistant in natural language, according to one listing on the Claude marketplace. That listing is for the Zoho PageSense MCP Server, also called the Zoho PageSense MCP connector, which it describes as giving AI assistants this ability for both website experiences and website visitor behavior.